**Do Claude subscriptions come with credits for the API?**

A developer who subscribes to a Claude plan and wants to try the Claude API may already have credits to claim. Since October 7, 2026, monthly API credits have been included with three plans: Team, Ultra, and Max. Someone on one of these plans claims the credits by following Anthropic's instructions for them.